**Which URLs will `web_fetch` actually open in a Managed Agents session?**

In Claude Managed Agents (beta), the built-in `web_fetch` tool opens a URL only if it has already appeared in the session through one of five accepted sources:

- the text of a user message, including end-user text your application relays
- the description of a `user.define_outcome` event
- the address of a web search result
- the text of a page `web_fetch` returned earlier, as long as it isn't a PDF and the full URL is shown
- the text of a custom tool's result, when Claude called that tool directly and the result isn't marked `is_error: true`

The URL also has to pass the tool's domain lists, such as `allowed_domains`.